# Choosing how the ant CLI authenticates

The `ant` CLI for Claude Platform accepts several credential sources. Match the situation to the option.

**You have an API key and want every shell to use it.** Keys come from the Claude Console (https://platform.claude.com/keys/api-keys), and `ant` reads them from `ANTHROPIC_API_KEY`. Append `export ANTHROPIC_API_KEY=sk-ant-api03-...` to `~/.zshrc` for zsh or `~/.bashrc` for bash, then `source` that file. Windows users run `setx ANTHROPIC_API_KEY "sk-ant-api03-..."` and start a new terminal.

**One run needs a different key.** Pipe the key to the command and pass `--api-key-stdin`.

**Your personal or service account key is scoped to the organization.** Tell the CLI which workspace to run in, using a `wrkspc_...` ID. The flag is `--workspace-id`, and the automatically read variable is `ANTHROPIC_WORKSPACE_ID`.

```bash
ant messages create \
  --workspace-id wrkspc_01... \
  --model claude-opus-5-6 \
  --max-tokens 1024 \
  --message '{role: user, content: "Hello, Claude"}'
```

**You sign in interactively and work in several workspaces.** One sign-in token covers a single workspace at most. Create one named profile (a stored sign-in) per workspace, for example with `ant auth login --profile other-ws`, choosing the workspace in the browser or with `--workspace-id`. That sign-in activates the new profile, and `ant profile activate default` returns you to `default`.

**You call Claude Models on Google Cloud (Anthropic managed).** Google Application Default Credentials replace both the sign-in and the key. Provide `--google-cloud-project` and `--google-cloud-workspace-id`, or export `ANTHROPIC_GOOGLE_CLOUD_PROJECT` and `ANTHROPIC_GOOGLE_CLOUD_WORKSPACE_ID`. Keep competing API keys, authentication tokens, configuration profiles and Anthropic federation variables unset, since they can win. Then check that `ant auth status` marks the `Google Cloud` row `(active)`, repeating any flags that you used.